The Deployment Orchestrator Agent, an example in the advanced plugin of Anthropic's plugin-structure skill (the sample `enterprise-devops`), names five areas under its Expertise heading. Deployment strategies cover blue-green, canary and rolling updates. Dependency management covers service startup ordering and dependency injection. Health monitoring means service health checks and metric validation. Rollback automation is automatic rollback on failure detection, and approval workflows are multi-stage approval processes.